**Keeping a Claude Code skill manual**

Some workflows, such as a deployment, should start only when a person types the skill's slash command. To stop Claude from picking up such a skill on its own, add `disable-model-invocation: true` to the frontmatter of its `SKILL.md`. The value is `false` if you omit the field. Check the side effects before turning it on: subagents will not get the skill preloaded, and a session-scoped scheduled task whose prompt is this skill will not run it when the task fires.

```yaml
---
name: my-skill
description: What this skill does
disable-model-invocation: true
---
```